**I allowed `aws-external-anthropic:*` on my workspace ARN in Claude Platform on AWS. A star means everything, so shouldn't my service account be able to list workspaces?**

The wildcard does match `ListWorkspaces`, but that action is account-scoped, and restricting `Resource` to a workspace ARN silently filters such actions out. `CreateWorkspace`, the encryption key actions, and the account-scoped telemetry destination actions drop out the same way.

For a service account that must enumerate workspaces, add another `Allow` statement that isn't tied to the ARN:

```json
{
  "Effect": "Allow",
  "Action": "aws-external-anthropic:ListWorkspaces",
  "Resource": "*"
}
```